CLAUDE.md instructions in Claude Code work better when they are specific. "Use 2-space indentation" gets better results than "format code nicely." Consistency between files matters too: when two CLAUDE.md files give different guidance for the same behavior, Claude may choose one of them arbitrarily. If an instruction isn't being followed, tighten its wording and look through your CLAUDE.md files for conflicts.